The `max` value of each Claude apps gateway sign-in limit under `rate_limits` applies per client IP address, and it is sized in three steps:

1. Divide the number of developers by the number of egress addresses they share.
2. Estimate how many developers on one address sign in within one `window_seconds` period, which defaults to 10 minutes.
3. Double that estimate.

The doubling covers retries and developers who sign in to both Claude Code and Claude Desktop.